A youth soccer league's scheduling agent needs a separate place to remember things for each team, and the league office wants to see which of those places were set up during spring registration.

Both needs are met by one URL in Claude Managed Agents (beta). A memory store is workspace-scoped memory that persists across sessions, and `/v1/memory_stores` is its collection endpoint. `POST` (CreateMemoryStore) creates a store from `name`, `description` and `metadata`:

```
POST /v1/memory_stores
anthropic-beta: agent-memory-2026-07-22

{"name": "U12 Falcons", "description": "Field and practice preferences"}
```

`GET /v1/memory_stores` (ListMemoryStores) lists stores. For the office view, `created_at_gte` and `created_at_lte` bound the creation time to the registration window, and `include_archived` governs whether archived stores appear. Adding `managed-agents-2026-04-01` next to the memory beta header on these requests returns a 400.